**We don't want Claude Science touching our cluster at all. Which switches do I need?**

An Owner on a Team or Enterprise plan should turn off both **SSH** and **Remote Control**, found under **Remote compute** in **Organization settings > Claude Science**. Each one is a way for members to connect a server or cluster, so keeping Claude Science off those machines takes both. If you change your mind and want just one route, you can allow **SSH** while leaving **Remote Control** off.

Check versions as well: blocking SSH needs Claude desktop app version 18.57950.2 or later. The **SSH** setting also applies to the standalone Claude Science app, and changing **Remote Control** changes it in Claude Code.